A developer building his own agent app has connected many servers, and tool descriptions fill much of the context before any work begins. In the Model Context Protocol (MCP), the server securely exposes capabilities while the client, his app, orchestrates them and manages context, so the fix belongs on his side. Anthropic recommends that MCP clients use progressive-disclosure patterns, and one of them is tool search. Tool search defers loading tool definitions instead of loading them all upfront. The agent searches the catalog at runtime and pulls in relevant tools when it needs them. Anthropic reported on April 22, 2026 that in its testing, tool search tended to cut tool-definition tokens by 85%+ while maintaining high selection accuracy.